Keeping the environment secret away from user sessions isn't possible on a fixed fleet of Claude Code self-hosted runners, because each host both stores the secret and executes sessions. The separation comes from replacing the secret on runner hosts with a single-use credential, the work order, that is good for registering one runner and expires afterward. An orchestrator keeps the secret, and its `spawn-runner` hook must launch every runner on a host other than the orchestrator's for the benefit to hold. This design is on-demand runners, part of self-hosted environments, which Team and Enterprise plans have in public beta.